Code that gathers claude.ai project IDs from more than one source can't look for the same name each time. With results from the Compliance API's List projects, it reads `id`. With results from the Claude Enterprise Analytics API, it reads `project_id`. With the file from **Export CSV** on claude.ai's spend by project or tag page, the data must be grouped by project, and the value sits in the **Project ID** column. The IDs are what the project tag endpoints, currently in beta, need.